Noor leads a platform team whose repositories live on github.com. She'd like Claude's sessions to work with them without her team wiring up git credentials by hand, and she wonders whether the access that claude.ai arranges still functions behind their proxy.

That access is Anthropic-managed git, the git access that claude.ai sets up for a Claude Code session. Behind the self-hosted Agent Proxy (public beta), it works for github.com on runners that meet the requirements of the Anthropic git proxy.

There is a trade-off if Noor also blocks GitHub hosts with Claude Tag bundle rules or a request hook. On a runner that uses Anthropic-managed git, more GitHub access through Anthropic can stay open despite those blocks, such as calls to the built-in `mcp__github__` tools. She should review that limit before turning the feature on.